A revenue operations team runs an internal dashboard with a card for each sales tool. When someone opens the card for the team's sales toolkit, the developer's code pages through the organization's whole plugin inventory just to find the one record whose ID it already has.

For Claude Enterprise organizations, the Plugins API has a direct lookup. `GET /v1/organizations/plugins/{plugin_id}` returns one plugin, so the full listing is unnecessary when the ID is known. The call needs an Enterprise Admin API key, and the `read:plugins` scope covers it. With the Python SDK:

```python
client = anthropic.Anthropic()

plugin = client.organization.plugins.retrieve("plugin_01Hq3vX8kZcN2mB7pR4tY9wL")

print(f"id: {plugin.id}")
print(f"name: {plugin.name}")
```

The Plugins API is not available to Claude Platform (Claude Console) organizations or to organizations with HIPAA readiness enabled.